A wind farm operator's developer has a server that rejects outdated maintenance manuals, yet technicians keep attaching them on claude.ai without being refused. The rejection logic passes every unit test.

The organization's settings are the place to look. The server handles file checks, the Inference hooks feature (beta, Claude Enterprise) in which an AI security server answers `allow` or `deny` for a covered upload. The standard flow, where that verdict decides whether the upload goes ahead, applies under these conditions:

- **Check files** is on.
- **Enforce verdicts** is on.
- The organization is outside shadow mode.
- The upload falls inside the rollout percentage.

**Limit by role** applies to file checks too, so the developer should compare that setting with the technicians' roles. If everything lines up, the remaining question is whether this kind of upload is covered, since file checks cover only some uploads on claude.ai.